A company that already classifies its files and email can carry that classification over to its employees' use of Claude. Anthropic announced this capability on December 9, 2026, as Claude Enterprise support for Microsoft Purview sensitivity labels, also referred to as MIP. The labels involved are the ones the company already has in use for files and email.